**Choosing between fakechat and iMessage for a first Claude Code channel**

Channels, a research preview feature of Claude Code, are MCP servers installed as plugins that deliver outside messages into a running session. Two of them need no bot token, and they suit different goals.

**Pick fakechat to see how channels behave.** It is an officially supported demo that serves a chat UI on localhost, with nothing to authenticate and no external service to configure. You type in the browser, the text lands in your Claude Code session, and Claude's reply comes back to the browser. It is a trial run before Telegram, Discord, or iMessage.

**Pick iMessage to reach Claude from Messages.** This channel also avoids tokens and external services, because it reads the Messages database directly and answers through AppleScript. It requires macOS.

**Check the prerequisites for the fakechat demo.** Claude Code must be installed and authenticated with a claude.ai account or a Claude Console API key. Bun must be present because the pre-built channel plugins, iMessage included, are Bun scripts; `bun --version` confirms it. In a Team, Enterprise, or managed Console organization, an admin has to enable channels in managed settings. Amazon Bedrock, Google Cloud's Agent Platform, and Microsoft Foundry do not support channels.

**Run both in one session if you want.** The `--channels` flag takes several plugins separated by spaces, so a Mac with both plugins installed can enable them together:

```bash
claude --channels plugin:fakechat@claude-plugins-official plugin:imessage@claude-plugins-official
```